The **More actions** menu in a destination's row, on the Claude Console's OpenTelemetry settings page, lets certain developers add a workspace to a **Selected** telemetry destination or remove it. (**Selected** destinations receive Claude API spans only from chosen workspaces.) You need the developer role in the organization and the Workspace Admin role in that workspace, and you first set the **Workspace** filter to it. Claude Platform on AWS differs: its Console has no Workspace Admin role, and your IAM policy determines who can do this.